Your agreement with the cloud provider decides the matter on three Claude Code providers: the AWS agreement for Amazon Bedrock, the Google Cloud agreement for Google Cloud (Google managed), and the Azure agreement for Microsoft Foundry each govern Zero Data Retention. Elsewhere the conditions differ. Customers of Google Cloud (Anthropic managed) request Zero Data Retention by contacting their Anthropic account representative, accounts on Claude Platform on AWS or the Anthropic Console must qualify, and claude.ai subscribers need a qualified Enterprise account.